Anneke's command-line recorder compiles cleanly, asks Zoom to authenticate, and waits until it times out. Her event handlers stay silent the whole time.

Both symptoms appear in the quick reference of the Zoom plugin's Windows Meeting SDK troubleshooting checklist, from `anthropics/knowledge-work-plugins`. An authentication timeout is fixed by adding a Windows message loop. Callbacks that do not fire call for the same message loop plus one more check: `SetEvent()` must be called first, so the event listener is registered before the SDK method runs.

```cpp
// CORRECT: Set listener before SDK actions
AuthServiceEventListener* authListener = new AuthServiceEventListener(&OnAuthComplete);
authService->SetEvent(authListener);
authService->SDKAuth(authContext);  // Now callbacks will work
```

Reversing the last two calls sets the listener too late. Anneke adds the message loop and confirms that `SetEvent()` precedes `SDKAuth()`.